**Contextual Embeddings**

Contextual Embeddings is a retrieval technique presented in the Claude Cookbook guide "Enhancing RAG with contextual retrieval" on September 13, 2024. In basic Retrieval Augmented Generation (RAG), documents are split into chunks, and each chunk is turned into a vector by itself, so it often lacks sufficient context. With Contextual Embeddings, Claude writes a brief description that "situates" each chunk within the document it came from. The chunk and that description are then embedded together, which produces a richer vector representation for search.